**First time publishing a plugin from CI. How do I pick where it goes, and how do I get the version ID back?**

In the Claude Enterprise Plugins API, start by finding a marketplace that accepts uploads:

```
GET /v1/organizations/plugin_marketplaces?owner_type=organization&source=manual
```

Then create the plugin from your first build, passing that marketplace's ID as `marketplace_id`:

```
POST /v1/organizations/plugins
```

Leaving out `marketplace_id` puts the plugin in the library marketplace.

This first build becomes the served version, the one members receive. Its ID comes back in the response as `latest_version_id`. Save it, since later setup steps, such as checking the content scan and pinning the plugin, use that ID. The Enterprise Admin API key for this workflow needs `read:plugins` and `write:plugins`.